**Getting Claude to answer from a company's own documents**

A support team may want Claude's replies to rest on its knowledge base, and an engineering team may want generated code to take its codebase into account. Analysts doing financial or legal work, and employees asking questions about internal company documents, share the same need: responses that use a specific corpus of documents. The approach that gives Claude access to such material while it answers is called Retrieval Augmented Generation (RAG), and any document corpus can serve as its knowledge base.